How do you keep Claude from overthinking a crossword clue? The author of a puzzle-building tool guesses that a token allowance will do it, and adds `budget_tokens` to a Claude API request that uses adaptive thinking, the mode where Claude can skip reasoning on requests that it can answer directly. The API replies with a 400 `invalid_request_error`:

```text
thinking.adaptive.budget_tokens: Extra inputs are not permitted
```

Adaptive thinking has no token budget, so the field is rejected. The control to use is effort. The author deletes `budget_tokens` from the `thinking` object and sets effort on the request. A lower effort suits clues that don't need much reasoning, and a higher one suits requests that need more. No effort level guarantees that a response contains a thinking block.